Six reasons for leaving a session are defined in the Zoom Video SDK for Windows: `EndByHost`, `HostEndForAll`, `KickedByHost`, `Timeout`, `SessionIdleTimeout` and `Default`. In C++ none of these stands alone, because every constant is written with `ZoomVideoSDKSessionLeaveReason_` in front of it. The Windows API reference of the partner-built Zoom plugin for Claude collects the six under the enum `ZoomVideoSDKSessionLeaveReason`.

```cpp
ZoomVideoSDKSessionLeaveReason reason = ZoomVideoSDKSessionLeaveReason_KickedByHost;
```